**Auditing old tickets, I found one from July 2025 titled "request the new Opus 4 rate limits." We were on usage tier 3. Did someone forget to do that?**

Nothing was missed. Anthropic increased Claude API rate limits twice that month: for Claude Sonnet 4 on July 17, 2025, and for Claude Opus 4 on July 24, 2025. In both cases, customers with usage tier 1–4 rate limits got the change applied to their account immediately, with no action needed. Tier 3 falls inside that range, so the Opus 4 increase reached your account without a request. The no-action statement was made for tier 1–4 customers specifically.